**Measuring how long a runner takes after a work order**

How many seconds pass between a work order and the handover of the first session? On runners started for a session, Claude Code's self-hosted runner reports this as `claude_code_self_hosted_runner_order_to_first_session_seconds`. A related interval, from work order issued to registration accepted, is reported on orchestrator-spawned runners as `claude_code_self_hosted_runner_order_to_registered_seconds`. Both values appear in the runner's `/metrics` and were introduced in release 2.1.330.